**Rolling out a tool fix to months-old threads**

Site managers at a construction firm each keep one long conversation per building project. While adopting Claude Sonnet 5.6, the developer removes `nullable` from a strict tool's schema, because that model returns a 400 error for most keywords outside JSON Schema. The plan is to deploy the corrected tool definition to every thread at once.

That plan risks a second error. When a request sends a thinking block back, the API checks that the system prompt, tools, and messages before it haven't changed. A revised tool definition in an ongoing thread fails the check, and Claude Sonnet 5.6 returns a "bound to a different conversation" 400 error by default on the Messages API.

Any migration fix that changes a request's tools should be applied in new conversations. The developer starts fresh project threads with the corrected schema.